An operations manager at a small wholesaler is making a checklist of ways automated reports could mislead her, and she wants real cases rather than theory.

The "Absent is not zero" file in Anthropic's Small Business plugin for Claude lists nine, summed up as "Nine instances, nine different connectors, one mistake." Among them:

- An aging report truncated to the top 10 was read as receivables of USD 25,907; the true total was USD 37,055.
- A P&L summary that omitted expenses was read as 100% gross margin, with USD 984,591 of expenses in the rows below.
- Inventory tracking switched off for a variant was read as a product nobody buys; it was the best-selling coffee.
- Four unprocessed older payrolls were read as one payroll due.
- A processor balance of `available: 0` was read as no money, while USD 3,071 was pending.

In each case a gap in the data was read as a fact about the business.